**Can I rehearse the Claude sign-up path before our listing shows the dialog?**

*Chicken-and-egg problem: the dialog box is off for our connector listing, so nobody can click Continue with Claude.*

You can reproduce the click by hand. **Continue with Claude** adds `idp_hint=claude` to the request that Claude sends your authorization server, so add it yourself:

1. As your test Claude account, add the test server to Claude as a custom connector and connect it.
2. When the browser reaches your authorization endpoint, append the parameter to the URL and load it again.

```text
https://auth.example.com/authorize?response_type=code&client_id=CLAUDE_CLIENT_ID&...&idp_hint=claude
```

`CLAUDE_CLIENT_ID` is the client ID that your server uses for Claude. If you built the optional **Continue with Claude** page, click its button next. Signing in with Claude is in beta.